Conversation history in standard Claude Desktop lives on Anthropic's backend, and the user is known by an Anthropic account. Another deployment mode keeps conversations on the user's own disk, with the exception that SSH remote sessions are also stored on the remote host. Identity in that mode is a random device identifier, with an account added where the deployment uses one. That mode is Claude Desktop on third-party (3P), in which the organization configures its own inference provider.